**OpenTelemetry is running in my C# app, yet no spans appear for Claude API requests. What did I miss?**

Check whether your tracer provider includes the SDK's sources. The Anthropic C# SDK emits OpenTelemetry spans when your application adds those sources to its tracer provider, and the call that does it is:

```csharp
AddSource("com.anthropic.sdk.csharp*")
```

Copy the string exactly, including the trailing asterisk. With the sources added, each request that the SDK sends produces a span, which is OpenTelemetry's record of a single operation. Getting those spans into your observability platform is a further step, covered in Anthropic's guide "Set up OpenTelemetry with the Anthropic SDK".